**If I sign in to the Verification Portal with our customer-serving organization and then switch to the internal one, is that safe? We offer EFS to customers.**

Not yet. For a company that offers Enterprise Frontier Safeguards (EFS) to its customers, two actions are off limits for now: opening Anthropic's Verification Portal from the internal organization, and switching to that organization inside the portal. Switching is no workaround, because either action can block the link.

The restriction lasts until your internal organization is linked to the organization that serves your customers. Anthropic's procedure called Get Enterprise Frontier Safeguards for your internal organization gives the order to follow, so work through that before selecting the internal organization.